**If I have Claude rewrite one paragraph in Word, won't it wreck the numbering and fonts so I have to reformat everything?**

That cleanup isn't how editing works in Claude for Word, the Word add-in available on Pro, Max, Team, and Enterprise plans. Select the passage, then tell Claude what to change, for instance "Tighten this paragraph and drop the passive voice." Claude edits only the selection and preserves the styles, numbering, and formatting around it.

The new text also inherits the paragraph style, font, and numbering of the surrounding content. The same approach handles requests such as "Rewrite this clause to make the indemnification mutual" or "Simplify this section for a non-technical audience."